An application that needs to know a Claude model's token limits or supported features can look them up in code. The limits arrive in the `max_input_tokens` and `max_tokens` fields, and feature support arrives in an object named `capabilities`. These are returned for each model that is available. The endpoint that supplies them is List Models (`models/list`), which belongs to the Models API on Claude Platform.